Can a company get zero data retention (ZDR) by applying to Anthropic from its vendor's enrollment link if what it purchases from that vendor is API access? On Claude Platform the answer is no: ZDR on Covered Models can't be obtained through the end-customer application path in that case. The user profile for a company in this position is a `passthrough` user profile.